**Attribution: tracing Claude spend to workspaces, keys and people**

Attribution means assigning usage or cost to whoever caused it. The legacy Usage and Cost API, supported for Claude Console organizations and accessed with Admin API credentials, does this through grouping, and each dimension has cases that need interpretation.

*Workspaces and line items.* The cost endpoint, `/v1/organizations/cost_report`, groups in two ways: `group_by[]=workspace_id` divides cost among workspaces, and `group_by[]=description` gives a detailed breakdown whose results carry parsed fields such as `model` and `inference_geo`. The default workspace has no ID in these reports. Its usage and its costs both carry a `workspace_id` of `null`.

*API keys.* The usage endpoint, `/v1/organizations/usage_report/messages`, can group by API key, but some traffic never had one. Requests made from the playground in the Claude Console, and from the legacy Anthropic Workbench that preceded it, are not tied to a key. Their `api_key_id` stays `null` even in a report grouped by that dimension.

*Service accounts.* A usage report can contain an identifier of the form `svac_...` that nobody in the organization set up. Some Claude Managed Agents sessions report their usage under a service account that Anthropic manages, and that account is not listed among the service accounts the organization creates.

*People.* Per-user cost for Claude Code comes from a different API. The Usage and Cost Analytics API, which is in beta and is the recommended choice for new integrations, returns it from its cost endpoint with `products[]=claude_code&group_by[]=actor`. Grouping by `api_key_id` instead yields cost per API key. The Claude Code Analytics API is another option, providing estimated costs per user along with productivity metrics.